A research agent on the Claude API that works for many turns piles up messages and tool results, and sooner or later it nears the context window limit. Chat interfaces like claude.ai can handle a full window in rolling "first in, first out" fashion, but standard API requests preserve previous turns completely. For long-running conversations and agentic workflows of this kind, the primary strategy is server-side compaction.